Volunteers rotate through a food bank's tech committee every few months. The coordinator has been adding, promoting and dropping people by hand and wants a small command-line helper to do it.

The Admin API covers all three jobs for a Claude Console organization:

```
POST   https://api.anthropic.com/v1/organizations/invites
POST   https://api.anthropic.com/v1/organizations/users/{user_id}
DELETE https://api.anthropic.com/v1/organizations/users/{user_id}
```

The first line invites a person, the second changes a member's role, and the third removes a member. Because each one changes who has access, all three count as sensitive actions, meaning that by default they require an access token carrying the `org:admin` scope rather than an API key. Such a token expires quickly, limiting the damage from a leak. If the helper sends an API key anyway, the response is a 403 with `api_key_sensitive_actions_disabled`, unless an admin has turned on the exception that lets API keys perform sensitive actions.